`budgetTokens` (Java and PHP SDKs), `BudgetTokens` (C# and Go SDKs), and `budget_tokens` are three spellings of one Claude API field: the manual token budget for extended thinking. Under any spelling, Claude 4.7 and later models reject it, and the API answers with a 400 error. The repair is adaptive thinking, in which Claude determines when and how much to think and the request carries no budget. In the Anthropic Python SDK, the argument changes like this:

```python
# Returns a 400 error on Claude 4.7 and later
thinking={"type": "enabled", "budget_tokens": 10000}

# Use this instead
thinking={"type": "adaptive"}
```